Pulling Claude Code metrics for each user and each day into a script is possible for API customers on the Claude Console, without opening the dashboard at platform.claude.com/claude-code. The credential needed for this is an Admin API key, and the interface that accepts it and supplies the daily per-user figures is the Claude Code Analytics API.